Studying alone for a national contest, a student worries about memorizing a confident-sounding solution that turns out to be wrong, with no teacher nearby to catch it. What happens when the tool cannot solve the problem? The math-olympiad plugin, which Anthropic publishes for Claude Code in the `claude-plugins-official` marketplace, is designed for calibrated abstention. That means it says "no confident solution" rather than bluff. The student may therefore submit a problem and receive those words in place of a proof. Abstention is one of four parts of the approach listed in the plugin's README, along with context-isolated verification, pattern-armed adversarial checks and a presentation pass.